**Why `drop_block_probe.py` ships with a self-test**

The self-test in `drop_block_probe.py`, a Python probe for the Claude API, establishes that a break measurement deserves trust. On models with preserved thinking, Claude Fable 5.2 among them, editing earlier history invalidates later `thinking` blocks, and a count of such breaks means something only after the API has been seen reporting one made on purpose. The test therefore mints a thinking block in a one-turn conversation, replays it unchanged as turn two, and replays it again with the first user message altered.